**Decision guide: choosing the next harness pattern**

Beyond its basic quality loop, in which a builder agent writes features and an evaluator subagent grades them, the repository anthropics/cwc-long-running-agents lists a next layer of patterns under "Going further." Each suits a different need.

**If the run should continue without a person starting each session,** use the unattended loop. It caps session length, and an outer script launches the next session: pick the next feature, build, evaluate, reset. The `ralph-loop` plugin is given as a reference.

**If the starting point is a one-line ask,** add a planner agent. A first session expands the ask into a `BUILD_PLAN.md`, and the loop then runs against that plan.

**If "done" needs defining feature by feature,** use sprint contracts. The builder and evaluator agree on what completion means for each feature and write it to a file that the hook enforces.

**If the work is subjective,** write a grading rubric. The README counts a rubric as a fourth core piece of the quality loop but ships none, because it is project-specific. The pattern replaces binary pass/fail with scoring principles (functionality, design, craft, originality) and few-shot examples for the evaluator. The `frontend-design` plugin is the pointer here.

**If the builder's screenshots are not enough evidence,** make the evaluator browser-verified so that it opens the running app itself. Add `@playwright/mcp` or Claude in Chrome to `tools:` in `agents/evaluator.md`.

**If you would rather not operate the infrastructure,** the hosted-runtime option is Claude Managed Agents, where Anthropic hosts the loop, sandbox and scheduling.